A startup founder, Noor, has a working prototype that uploads short microphone clips from a browser and stitches the text together. She wonders whether it can be the foundation of the live-transcription product she plans to sell.

According to the `scribe` skill in the partner-built Zoom plugin for Claude, it should not be her first choice. That pattern, in which the browser sends a chunk every 5 seconds as a Zoom Scribe fast-mode upload, is pseudo-streaming over repeated file uploads. The skill says it is best kept as a lightweight demo or constrained fallback, and states: "do not choose it first for a true live-transcription product".

When the requirement is truly live media stream ingestion or lower-latency continuous audio, the skill routes to `rtms` instead. Noor's product needs continuous live audio, so `rtms` is where her planning goes.